**Q: Is there a webinar where Anthropic's own marketing people show how they use Claude? Who presents it?**

Yes. "Claude for Marketing Ops and Analytics" is an on-demand Anthropic webinar presented by two members of Anthropic's marketing team. Ian Chan works in Marketing Operations & Analytics at Anthropic, and Annabel Custer works in Campaign Operations there. The two show the Claude Cowork workflows that they run every week in their own jobs. One of those workflows produces a weekly metrics report, and another handles campaign ops intake and includes an example of a fully automated webinar build.